**A morning health check for stored logins**

Each morning, a newsroom research assistant runs a script to confirm that the saved authorizations for its outside tool servers are still good before reporters arrive. The developer reasoned that checking is a read-only act and gave the script `roles/claude.viewer`. Listing the credentials succeeds, but the check returns HTTP 403.

On Claude Models on Google Cloud (Anthropic managed), credentials live in vaults, and checking a stored MCP OAuth credential has its own route and its own Google Cloud IAM permission, `vaults.verify`:

```
POST /v1/vaults/{vault_id}/credentials/{credential_id}/mcp_oauth_validate
```

Only `roles/claude.user` and `roles/claude.admin` hold `vaults.verify`. The Viewer role contains just the `get` and `list` permissions on workspace resources, so its `vaults.get` lets it list and read credentials and no more. Granting `roles/claude.user` on the Google Cloud project authorizes the morning check.